The anthropics/commerce-agents repository defines each of its two agents, the shopping agent and the merchant agent, a single time. That one definition consists of a prompt, skills, tool contracts and gates. It then runs in three places: on the Messages API, on the Claude Agent SDK and on Managed Agents. Four runnable example businesses, called verticals, show both agents working over the same libraries.